Because the order in which a proof was discovered is almost never the order in which it should be read, Anthropic's math-olympiad skill gives the rewrite to a subagent that has seen none of the discovery. This fresh subagent receives two things: the proof, already verified, and instructions to find its cleanest presentation. Checking correctness is explicitly not its task. The instructions are the Presentation Pass Prompt, found in the skill's reference file `presentation_prompts.md`.